**Beginner question, sorry! I put `"./upload_me.txt"` straight into the `File` field when uploading to Claude's Files API in Go, assuming it wanted a path. What type does it really expect?**

It expects an `io.Reader`, Go's interface for something that bytes can be read from. Open the file with `os.Open`, defer its close, and wrap the reader in `anthropic.File()`, which adds the filename and content type for the multipart encoding:

```go
f, _ := os.Open("./upload_me.txt")
defer f.Close()

meta, err := client.Files.Upload(ctx, anthropic.FileUploadParams{
    File: anthropic.File(f, "upload_me.txt", "text/plain"),
})
```

The path goes to `os.Open`, while the `File` field of `anthropic.FileUploadParams` receives the wrapped reader. This form of the call, on `client.Files` without a beta header, needs Claude API Go SDK 1.65.0 or later.